**Q: I'm updating our dependency inventory, and my notes list Anthropic's Python SDK as MIT-licensed. Is that still accurate?**

Only in part. The Anthropic SDK for Python, the `anthropic` package for accessing the Claude API, is licensed under the Apache License, Version 2.0, after a change from the MIT License. Two things remain under the MIT License: versions of the SDK released before that change, and third-party contributions merged before it. Your notes are therefore correct for a version released before the switch, but not for the project's current license. In the anthropics/anthropic-sdk-python repository, `LICENSE` has the details of the Apache 2.0 license and `LICENSE-MIT` covers the MIT License.